**Finding out why a scheduled job never ran**

Sofia, an operations lead, relies on a Claude Code routine that runs in a cloud session to prepare a morning dependency report. One day no report arrives. She starts messaging colleagues to ask whether anyone changed something, because she cannot tell whether the run failed or never began.

The routine's own page is the place to look. For cloud sessions, Claude Code 2.1.302 (October 16, 2026) added a banner on a routine's page that says why its last run didn't start. One example of such a reason is that the organization reached its limit on concurrent cloud sessions, the number that may run at the same time.

Sofia opens the routine's page and reads the banner. It covers the most recent run and explains the case where that run did not start.